**Writing back to a frustrated customer**

Two days into a customer's integration outage, Tomasz, a customer success specialist at a logistics platform, is staring at an angry email. He needs a reply that sounds professional and suits how serious things have become.

With Anthropic's Customer Support plugin, he can use `/draft-response`. The command drafts a professional customer-facing response tailored to the situation, the urgency and the communication channel. Tomasz describes what is happening after the command, as in the README's illustrative example:

```
/draft-response Customer escalation — their integration
     has been down for 2 days and they're frustrated
```

For that input, the example shows Claude generating an empathetic, professional response. It acknowledges the frustration, takes ownership, provides a clear action plan with a timeline and offers a call. The README lists the command as drafting a response "for any situation."